Outputs as long as 300k tokens are possible on Claude Platform under three conditions. The request goes through the Message Batches API. The model is one of nine: Claude Opus 5.5, Claude Opus 5, Claude Opus 4.8, Claude Opus 4.7, Claude Opus 4.6, Claude Sonnet 5.5, Claude Sonnet 5, Claude Sonnet 4.6 or Claude Haiku 5.5, a group that leaves out Claude Opus 4.5. And a beta header is set, with this value:

```
output-300k-2026-03-24
```